List Users is the endpoint in Anthropic's organization API that lists the organization's members. It uses the GET method on the base path of the Users endpoints, with no user ID in the path:

```
GET /v1/organizations/users
```

It is one of four Users operations. The other three, Get User, Update User and Remove User, each target a single member through a `{user_id}` path segment.